**The testing pyramid in the testing-strategy skill**

The testing-strategy skill in Anthropic's Engineering plugin arranges tests in a testing pyramid, a three-level layout in which the widest level holds the most tests. Unit tests form the base and are labeled "Many, fast, focused". Integration tests occupy the middle level, labeled "Some, medium speed". End-to-end tests, abbreviated E2E, sit at the top with the label "Few, slow, high confidence". Moving upward, the number of tests falls and each level runs more slowly than the one below.